Cross-site analysis that happened less often and less deeply than needed was a central problem in one Claude case study. The cause was manual effort: membership, attendance, financial and program data came from each site separately, spread over multiple databases and thousands of records. A second pressure was volume, since stakeholder reports, tender submissions, operational documentation and communications all had to be produced with limited capacity. The case study presents these as the scale challenge that YMCA South Australia had before Claude.